**Q: Which SEP covers events in MCP, and what is the spec work supposed to pin down?**

The events specification for the Model Context Protocol (MCP) is SEP-3415, titled "Events Extension". SEPs are the proposals through which the MCP Tasks and Events Working Group does its specification work, and the group's charter lists four subjects for them to define: the trigger/callback mechanism, the subscription lifecycle, delivery semantics, and event ordering guarantees. This work serves the group's mission of defining how servers proactively notify clients of state changes. Don't confuse it with SEP-2663, the Tasks Extension, which is the same group's specification for durable asynchronous execution.